A crossword app asks the Claude API for one-line hints, and its developer can't see why a dozen visible words take so long when the app shows none of the model's reasoning. He has been estimating the wait from the length of the hint alone.

That estimate leaves out thinking. In the latency of a Claude API task, thinking tokens count as output tokens whether or not the thinking is displayed, so hiding them does not remove them from the term "output tokens ÷ output speed." Output speed, measured in tokens per second (OTPS), is how fast the response arrives between its first token and its last, and it also includes thinking. He should count thinking tokens together with the hint's tokens in both numbers. If he wants to shorten the wait through fewer output tokens, thinking is part of the total he is reducing.